# Design Note: Capping Claude Code Spend on Amazon Bedrock with a Claude Apps Gateway

**Context.** Our developers use Claude Code on Amazon Bedrock. As with Google Cloud's Agent Platform and Microsoft Foundry, tokens are charged to the cloud account, and the provider's billing console holds the spend controls. We cannot use Anthropic's analytics dashboards or the Claude Code Analytics API for this traffic, since Claude Code does not report metrics from our cloud to Anthropic.

**Decision.** We will self-host a Claude apps gateway. It attributes usage to each user, emits OTLP (OpenTelemetry) metrics that include token counts, and enforces per-user spend limits on all three of these cloud providers.

**Behavior at a cap.** When spending reaches a cap that an admin configured on the gateway, the developer sees a spend limit message. The cap can be that developer's own or a shared one, so a person may be stopped by a cap that others helped to reach. The gateway then blocks the developer's requests. Access comes back when an admin raises the cap, or when the cap resets, provided the cap is above $0. A developer under a $0 cap stays blocked until an admin raises it.

**What caps do not fix.** A cap stops spending but leaves its cause in place. On API and cloud-provider plans, unexpectedly high Claude Code spend generally has one of two origins: long sessions that nobody cleared, or Opus remaining the default model. Before raising a cap, admins will share the two highest-impact habits, which are clearing the session between unrelated tasks with `/clear` and picking a model that suits the job.